Months of green runs lead a warehouse robotics developer to believe that every Anthropic access event ever seen is still being checked. The job, however, pages through only the newest events.

For the Access Transparency transparency log (beta), a re-check happens when an event is read again from the Activity Feed. At that point the event must be served with the same index (its position in the log) and the same leaf bytes (the version byte plus canonical JSON that was hashed) as when it was first verified. The verifier compares against the record it saved for that event.

Coverage follows what the run reads. A run that re-reads only recent events re-checks only those, so the green status does not cover re-checking older ones. To include them, the developer verifies the saved copies of those events again.